**A 6-phase workflow for building scrapers**

Creating a production-ready scraper in Claude Code can follow a guided workflow of 6 phases. It runs from requirements gathering and site reconnaissance to selector extraction, pagination handling and final assembly, with the user walked through it along the way. The workflow is provided by the scraper builder skill, which is part of the Bright Data plugin listed in the Claude marketplace.